**Identifying a survey in the compliance feed**

To tell which in-app survey a launch record refers to in the Claude compliance activity feed (`GET /v1/compliance/activities`), read its tagged ID, a value like "srvy_01HX..." stored in `survey_id`. The name will not help, since survey names are not recorded anymore. The `claude_survey_created` activity still includes a `survey_name` field, but it is deprecated and its value is empty in every record.